# Troubleshooting Claude Code After an Upgrade Through 2.1.128–2.1.133

**"One of my MCP servers is skipped with a warning."** Check its name. Claude Code 2.1.128 made `workspace` a reserved MCP server name, and existing servers called that are skipped. In the same release, `/mcp` started listing how many tools each connected server has and flagging those that connected with 0 tools.

**"An app I run through the Bash tool no longer uses the CLI's OTLP endpoint."** That follows from 2.1.128. Subprocesses, namely Bash, hooks, MCP and LSP, stopped inheriting `OTEL_*` environment variables, so applications instrumented with OpenTelemetry no longer pick up Claude Code's own endpoint.

**"My unpushed commits are missing from a new worktree."** `EnterWorktree` had branched from local `HEAD` since 2.1.128. Version 2.1.133 introduced the `worktree.baseRef` setting, and its default, `fresh`, moved the base back to `origin/<default>`. Set `worktree.baseRef: "head"` to keep unpushed commits. The setting also applies to `--worktree` and to agent-isolation worktrees.

**"`--channels` is not enabled for my API key."** Console (API key) authentication has been supported for `--channels` since 2.1.128. Console organizations with managed settings have an extra requirement, which is setting `channelsEnabled: true`.

**"Synchronized output is not active in Emacs `eat`."** Auto-detection misses some terminals, and `eat` is one. From 2.1.129, `CLAUDE_CODE_FORCE_SYNC_OUTPUT=1` force-enables synchronized output on them.